An events planner, Rafael, needs his agent to turn vendor quotes into a spreadsheet and a slide deck. He is tempted to attach every add-on available, just in case.

Skills in Claude Managed Agents are filesystem-based, on-demand expertise. They come in through the agent's `skills[]` array or through a mounted GitHub repository. Each `skills[]` entry has a `type` (`anthropic` or `custom`), a `skill_id` and an optional `version`, which is pinned or defaults to `latest`. Anthropic's prebuilt document skills use the short names `xlsx`, `docx`, `pptx` and `pdf` as `skill_id`, so Rafael needs `xlsx` and `pptx` with type `anthropic`.

Attaching everything has a cost. A session is limited to 500 skills, deduplicated across all agents in a multiagent session, and more skills slow sandbox start. He should attach only what the agent needs.